Tunnel entries in the agent MCP server picker on Claude Platform are limited to tunnels that pass two tests. The MCP tunnel (a research preview feature) must belong to the workspace in which the session is open, which is the workspace where the tunnel was created, and it must hold at least one active certificate. A tunnel that lacks a certificate gets listed once you register a CA certificate for it.